Memory versions are a resource of the Claude Memory Stores beta API, and two GET endpoints read them:

```
GET /v1/memory_stores/{memory_store_id}/memory_versions
GET /v1/memory_stores/{memory_store_id}/memory_versions/{memory_version_id}
```

The first lists memory versions, and the second retrieves one. In both paths, `memory_versions` comes directly after the memory store's ID rather than under an individual memory.